Taking on projects that would ordinarily be far too large for its headcount is something Blank Metal credits to a Claude-powered platform that it uses internally. The claim comes from Chief Revenue Officer Elli Rader, speaking in a Q&A with Anthropic about how the 30-person engineering firm, founded in 2025, operates on Claude. That internal platform is called Shippy.